**`output_style="executive"`**

`output_style` is one of the four parameters of `send_query()`, the Python function that runs the Claude Cookbook's chief of staff agent on the Claude Agent SDK. It picks a custom output style, which is a definition of how the agent communicates with a given audience. The example keeps these definitions in `chief_of_staff_agent/.claude/output-styles`, and its final demo chooses the one named `executive`:

```python
result, messages = await send_query(
    "/budget-impact hiring 3 senior engineers.",
    output_style="executive",
)
```

Several styles can be defined there, so the same agent can address different stakeholders.